Who decides which earlier reasoning a newly routed Claude model can use? The Claude API does, by omitting whatever the current model is unable to read. That makes client-side cleanup unnecessary: build one `messages` list and send it to every model, dropping only `role: "system"` messages for a model that does not accept them. Everything else remains in the request on each turn, including the `thinking` blocks written by other models.